A salon owner keeps her follow-ups in GoHighLevel but spends much of her day talking with Claude. She would like to see what is due and update her list without opening another screen.

Task Manager for GoHighLevel, a plugin listed in the Claude marketplace at claude.com/marketplace/plugins, is built for this. It lets users run their GoHighLevel tasks from the chat. That includes a plan for today, overdue and open tasks grouped by person, new tasks written in plain words, new dates, and done marks.

Project boards are covered too, with one condition: Project Management has to be turned on in her GoHighLevel location. She installs the plugin with the Add to Claude button on its listing.